During a network incident at Yuki's insurance company, the fleet of Claude Code workers shrank while sessions were still waiting. Her cluster scales with KEDA, and she wants to prevent a repeat.

Her Claude Code self-hosted environment (public beta, Team and Enterprise plans) uses an autoscaling query gated on `claude_code_self_hosted_orchestrator_connected == 1`, so that only orchestrator replicas whose latest poll succeeded feed the scaler. The orchestrator is the process that starts runners as sessions queue. In a full poll outage, with every replica disconnected, the gated query returns no data.

Scalers react to that differently. HPA holds the current replica count on a missing metric. KEDA's Prometheus scaler, at its default `ignoreNullValues: "true"`, reads the empty result as zero and scales in. The fix is this setting on the ScaledObject, optionally with a `fallback` replica floor:

```yaml
ignoreNullValues: "false"
```